**Change-impact note: three proposals and their effect on Access Transparency**

Our summarization service sends prompts through the Claude Messages API on Claude Platform, and our engineers use Claude Code. Prompts and responses from those two routes are what Access Transparency, Anthropic's record of views by its own personnel, treats as covered content. Two conditions narrow that: the API or feature must be eligible for zero data retention (ZDR), and the product or platform must be listed as covered in the Surface eligibility table. Each proposal below changes what is recorded.

**Proposal A: run nightly summaries through the Message Batches API, with inputs stored in the Files API.** ZDR covers neither API, and whatever ZDR does not cover, Access Transparency does not cover. This workload would leave the record. Anthropic-hosted stateful applications are excluded on the same grounds.

**Proposal B: let analysts paste documents into a Claude app instead of using our service.** The app options under discussion are claude.ai Enterprise seats, Claude for Work, Cowork and Claude in Chrome. None is covered. Personal Free, Pro, Max or Ultra plans would produce no records either.

**Proposal C: keep data in customer-owned storage.** On Claude Platform, Access Transparency has no record for data held there.

**Check for future proposals.** Look up each new API or feature in the feature eligibility table of Anthropic's data retention guide and confirm that it is marked ZDR eligible. Next, look up the product or platform in the Surface eligibility table. Finally, read the exclusions, since they apply in addition to both tables.